**`POST /api/copilotkit/agent/financial-assistant/run`**

`POST /api/copilotkit/agent/financial-assistant/run` starts an agent run in the copilot-kit-ag-ui demo, the Claude Managed Agents finance assistant in Anthropic's claude-quickstarts repository. The request carries an AG-UI body, the JSON format that the demo's AG-UI adapter receives. Its fields are `threadId`, `runId`, `messages`, `state`, `tools`, `context` and `forwardedProps`, and each message has `id`, `role` and `content`. The demo's `verify` skill uses this example:

```json
{"threadId":"t1","runId":"r1","messages":[{"id":"m1","role":"user","content":"hi"}],"state":{},"tools":[],"context":[],"forwardedProps":{}}
```